The repository-specific rules in `REVIEW.md` of anthropics/anthropic-sdk-go (the Anthropic SDK for Go) flag as Important any middleware that replaces `req.Body` without also setting two companion fields:

```go
req.Body          // replaced by the middleware
req.GetBody       // must also be set
req.ContentLength // must also be set
```

Without `GetBody`, later middleware and `net/http` can't resend the body on a retry or redirect. A stale `ContentLength` makes `net/http` fail the request. On the response side, the rules flag middleware that reads a whole `res.Body` up front without closing it and putting back a readable copy.